**Lab exercise: wire up a forced retrieval step (Claude Messages API, Python SDK, claude-opus-5)**

Goal: make Claude call your search tool, then answer with citations to `search_result` blocks, the content blocks that carry your documents.

```python
from anthropic.types import (
    MessageParam, TextBlockParam, SearchResultBlockParam, ToolResultBlockParam,
)

client = Anthropic()

knowledge_base_tool = {
    "name": "search_knowledge_base",
    "description": "Search the company knowledge base for information",
    "input_schema": {
        "type": "object",
        "properties": {"query": {"type": "string", "description": "The search query"}},
        "required": ["query"],
    },
}

def search_knowledge_base(query):
    return [SearchResultBlockParam(
        type="search_result",
        source="https://docs.company.com/product-guide",
        title="Product Configuration Guide",
        content=[TextBlockParam(type="text", text="The default timeout is 30 seconds.")],
        citations={"enabled": True},
    )]

messages: list[MessageParam] = [{"role": "user", "content": "What is the default timeout?"}]

response = client.messages.create(
    model="claude-opus-5", max_tokens=1024,
    tools=[knowledge_base_tool],
    tool_choice={"type": "tool", "name": "search_knowledge_base",
                 "disable_parallel_tool_use": True},
    messages=messages,
)

tool_use = next((b for b in response.content if b.type == "tool_use"), None)
if tool_use is not None:
    results = search_knowledge_base(tool_use.input["query"])
    messages.append({"role": "assistant", "content": response.content})
    messages.append({"role": "user", "content": [ToolResultBlockParam(
        type="tool_result", tool_use_id=tool_use.id, content=results)]})
    final_response = client.messages.create(
        model="claude-opus-5", max_tokens=1024, messages=messages)
```

Study questions, with answers:

1. *Which three keys define the tool?* `name`, `description` and `input_schema`; the definition reaches the API through `tools=[knowledge_base_tool]`.
2. *Why name the tool in `tool_choice`?* Doing so forces the call, so retrieval happens on every run.
3. *Why not read `response.content[0]`?* The `tool_use` block is not always first, so the code searches for it.
4. *Who performs the search?* Your function does, using `tool_use.input["query"]`.
5. *Where does the list of `SearchResultBlockParam` objects go?* Into the `content` of a `ToolResultBlockParam` whose `tool_use_id` matches `tool_use.id`. All four param types come from `anthropic.types`.
6. *What does `messages` hold before the second call?* The question, Claude's assistant turn, and the user message with the tool result, in that sequence. The second call returns the cited answer.